Support agents at Ingrid's company wait too long for the ticket labels that her Claude API integration generates. She picked a model on day one without much thought and has since been hunting for delays in her own code.

Model choice is one way to reduce latency, the delay in getting a response. A reference answer in the Claude Cookbook guide to retrieval augmented generation (RAG), published in July 2024, explained why: Anthropic offers different Claude models with varying capabilities and performance characteristics, and the model selected sets the balance between speed and output quality. Choosing the one that matches the specific need helps optimize for speed.

Ingrid's next step is to state what ticket labeling requires in quality and in response time, and then select the Claude model whose capabilities and performance match that requirement.